**Q: I'd like to show a "rooms closing soon" timer and pop up broadcast messages in my Windows Zoom client. Can the same listener that receives breakout roles tell me about those too?**

Yes. In the Zoom Windows Meeting SDK, `IMeetingBOControllerEvent` has breakout room status callbacks alongside its role callbacks. The Zoom plugin's example listener, in Anthropic's `knowledge-work-plugins` repository, overrides four:

- `onNewBroadcastMessageReceived(const zchar_t* strMsg, unsigned int nSenderID)` is for broadcast messages.
- `onBOStopCountDown(unsigned int nSeconds)` gives the seconds until rooms close.
- `onHostInviteReturnToMainSession(const zchar_t* strName, IReturnToMainSessionHandler* pHandler)` is called when the host invites the user back to the main session.
- `onBOStatusChanged(BO_STATUS eStatus)` reports status changes.

Your timer would use the countdown callback, which the example prints:

```cpp
void onBOStopCountDown(unsigned int nSeconds) override {
    std::cout << "[BO] Rooms closing in " << nSeconds << " seconds" << std::endl;
}
```